**Q: Paginated MCP list: when does the TTL clock start? At the first page or the last?**

Neither one sets it for the whole list. Under the Model Context Protocol (MCP) 2026-07-28 specification, each page response carries its own `ttlMs`, the time-to-live hint in milliseconds, and each page's freshness clock starts when the client received that particular page. A page is fresh while:

```
now < t_received + ttlMs
```

Here `t_received` is the local time at which that page arrived. Suppose two pages of `prompts/list` both carry `ttlMs: 300000` and the second arrives a minute after the first. Each one stays fresh for five minutes from its own arrival, so the first page goes stale a minute before the second.